A sailing school's exam tutor loads a long rulebook into its instructions on turn one and marks it for caching. The developer can't resend those instructions later and wonders whether the marker stops working.

It keeps working. The tutor uses message threads, in beta on the Claude API (header `message-threads-2026-08-12`), where `system` and `tools` go only on the create request. A `cache_control` breakpoint sent there on `tools`, on `system`, or on a message block ahead of the final one stays effective on every later turn.

A breakpoint on the last block of `messages` acts differently: it writes the cache on the request that carries it. For each new question and answer to be cached, every request needs a breakpoint, either on a block or as the top-level `cache_control`. A request lacking one might still read part of the conversation from the cache.